# Two real-time settings that fail in asynchronous Claude jobs

Receiving output as a stream and tuning synchronous latency are both features of real-time Claude calls. A batch runs asynchronously and hands back its results in one file, so neither has a role there. A validation error is the result of including `speed` (the Fast mode parameter) or `stream: true` in a request submitted to the Message Batches API.